**Applying the elicitation workaround to one server in `.mcp.json`**

To get a single Model Context Protocol (MCP) server on Java MCP SDK 0.11.0–0.17.0 past its rejection of Claude Code's elicitation capability, edit that server's object under `mcpServers` in `.mcp.json`. For an HTTP server called `inventory`, the result is:

```json
{"mcpServers": {"inventory": {"type": "http", "url": "https://mcp.example.com/mcp", "bareElicitationCapability": true}}}
```

The change needs Claude Code v2.1.281 or later plus a restart, and it should be removed after a server upgrade. The key placed beside `type` and `url` is `bareElicitationCapability`.